**Would `runc` be a reasonable default for self-hosted Claude Managed Agents on Kubernetes? It's already on every node we own.**

Treat it as the fallback. Anthropic recommends a sandboxed runtime, either gVisor or Kata, because it separates the commands that agents run from the kernel of the node. The case for `runc`, the standard container runtime, is nodes that can run neither of the two.

What you give up is isolation. An agent's commands under `runc` share the node's kernel, so a flaw in that kernel can give the agent control of the node, along with every pod running there. Having `runc` installed already isn't a reason to choose it if your nodes can run gVisor or Kata.